When every competitor repeats a claim until it means nothing, that position is crowded; when a competitor makes a claim it cannot fully deliver on, the position is vulnerable. A value proposition that buyers care about and nobody owns is unclaimed, and a new one produced by market changes (AI, remote work and compliance are the examples given) is emerging. Those four categories make up the positioning gaps and opportunities identified by the competitive-brief skill in Anthropic's product-management plugin.